**Decision guide: choosing a stack for a BUILD_PLAN.md in the riv2025 demo**

This guide applies to anthropics/riv2025-long-horizon-coding-agent-demo, an archived and unmaintained repository built for AWS re:Invent 2025. Its `prompts/BUILD_PLAN_TEMPLATE.md` states what the existing CI/CD pipeline supports and what a departure from it requires.

**If the plan can use the default stack,** it matches what the pipeline natively supports: a React + Vite frontend whose build lands in `dist/`, a backend on AWS Lambda + API Gateway, DynamoDB for persistence, and CDK for infrastructure. Two workflows do the deploying. `deploy-preview.yml` puts the frontend on S3 + CloudFront, and `deploy-infrastructure.yml` runs `cdk deploy` for the backend resources.

**If the plan needs another database,** such as RDS or Aurora, VPC configuration has to be added in CDK, because the default pipeline assumes Lambda + API Gateway + DynamoDB.

**If the backend runs on compute other than Lambda,** such as ECS or App Runner, new deploy workflows are required.

**If the frontend build writes somewhere other than `dist/`,** the find pattern in `deploy-preview.yml` must be updated, since that workflow expects a `dist/` folder.

**If any different stack is chosen,** with Next.js, PostgreSQL and ECS as the template's examples, the plan should note which workflows or IAM policies would need adjustment.

That last instruction appears in the template's `overview` element, the 3-5 paragraph opening of the plan. The overview also records the application's purpose and audience, its main workflows and value proposition, the architecture choice between monorepo and separate repos and between monolith and microservices, and the way the frontend talks to the backend.